Managed settings, device management, and an `apiKeyHelper` are the three channels through which an administrator can hand out LLM gateway details to Claude Code. An LLM gateway is a proxy that an organization runs between Claude Code and the model provider. What gets distributed is the gateway's address and its credential, and Claude Code picks both up at startup.